Review season arrives, and a director of engineering receives some self-evaluations that were dashed off and none at all from other people. She wonders whether a conversational format would change how engineers treat the exercise.

Jamf software engineer Nick Benyo described the same starting point to Anthropic. Before Jamf built its self-evaluation skill, a guided conversation in Claude Cowork, engineers either rushed through the evaluation or were overwhelmed and avoided filling it out entirely. Results were inconsistent, and managers had to work with whatever they got.

With the skill, Benyo said, the engineer walks away feeling they had a real conversation instead of the "painfully awkward self-promotion vibe" of a self-evaluation. When he went through it himself, the skill reframed something he had said about his own work, and he almost typed back "I feel so seen right now."